An engineer at a hotel booking company inherits a Claude Enterprise MCP tunnel from a colleague and needs to move it to a new certificate authority (CA). Three replacement procedures exist, and the right one depends on what was supplied when the tunnel was deployed. The deployment files show the answer.

- **Nothing supplied:** Helm values have neither `caSecret` nor `serverCertSecret`, or the Docker Compose `setup` service uses `--register-ca`. Replace the CA that setup created.
- **A CA and its key:** Helm values set `caSecret`, or the Compose `setup` service uses `--ca-dir`. Replace your own CA.
- **A server certificate:** Helm values set `serverCertSecret`. Docker Compose has no matching `setup` entry. Replace the CA of your server certificate.

This engineer finds `caSecret` in `values.yaml`, so the procedure for replacing your own CA applies, and the steps for a setup-created CA do not.